Claude Managed Agents is a prebuilt agent harness on Claude Platform that runs on managed infrastructure. Anthropic runs the tool loop and the multiagent orchestration, so the developer does not write them. State lives in sessions, which keep history and files on the developer's behalf. It is best for complex, long-running agents, while the Messages API is best for single-turn responses and low-level control.